About three months after the security team at an online tutoring service vouched for several Claude settings, those items went back to showing that nobody had vouched for them. The developer who runs the team's dashboard wants to know why and when to send reminders.

The statements were attestations on manual controls in Security posture, the claude.ai page that rates recommended security settings. When someone saves an attestation, Security posture gives it an end date 90 days after the save. Arrival of that date, `review_date`, ends the attestation, and a manual control with none in effect is `not_attested`.

The person saving can instead choose to save without an end date, and the attestation then gets none. Reminder logic built on Compliance API data should handle attestations with a date and attestations without one.